A museum's exhibit guide answers the first visitor question correctly, then fails with a 400 on the second. The developer wanted later requests to carry only the new question, but every request body still comes from one template containing the guide's instructions and its exhibit-lookup tool.

The guide uses message threads, a Messages API beta (header `message-threads-2026-08-12` on every request) that keeps a conversation on the server for a short time. In a thread, `system` and `tools` belong on the create request alone, together with any `cache_control` set on them. That first request carries `"thread": {"type": "create"}`. Later requests carry only the new messages and this field:

```json
"thread": {"type": "continue", "previous_message_id": "<previous response id>"}
```

The template has to drop both keys from those continue requests entirely, because sending `system` or `tools` even as `null` is a 400.